`if (!done)` after the `await foreach` catches a Claude Managed Agents (beta) stream that ended before the turn did. In C#, `done` becomes true only on a terminated event or on an idle event whose stop reason doesn't require action. A false value after the loop calls for a reconnect, without sending the message again. Logging `idle.StopReason.Type.Raw()` and `idle.StopDetails` records why the session went idle, and the details can show a refusal.

```csharp
bool done = false;
await foreach (var e in stream.Enumerate())
{
    switch (e.Value)
    {
        case BetaManagedAgentsSessionStatusIdleEvent idle:
            Console.WriteLine($"Idle: {idle.StopReason.Type.Raw()} {idle.StopDetails}");
            done = idle.StopReason.Value is not BetaManagedAgentsSessionRequiresAction;
            break;
        case BetaManagedAgentsSessionStatusTerminatedEvent:
            done = true;
            break;
    }
    if (done) break;
}
if (!done) throw new IOException("The stream ended before the turn did; reconnect.");
```